Demand is growing, and an infrastructure architect plans to spread her agents across a second machine. Before she does, she should know that the openshell-policy reference in `anthropics/claude-quickstarts`, which governs Claude Managed Agents sandboxes on NVIDIA OpenShell, works on one sandbox host.

The ledger, the stops, the evidence and the starting grants are files on one machine, and a second host has its own. A stop on one host does not reach the other. Shrink, which lists unused rules for removal, would on one host remove a rule used only on the other. Running a fleet needs those four in a shared store, and the reference does not build one.

Even on a single host there is a constraint on accounts. The dispatcher, the reviewer, the collector, `stop` and `resume` all write `state/`, so they run as the same account.